While auditing what his data engineering team installs into Claude Code, Tomasz notices something that looks contradictory. The team picks Anthropic's plugins from a catalog named `claude-code-plugins`, which lives in the anthropics/claude-code GitHub repository, yet he has read that those plugins are no longer built there. He wants to know where the installed code comes from.

The plugins README in anthropics/claude-code settles it. A marketplace is a catalog from which Claude Code's `/plugin` command installs plugins. The `claude-code-plugins` marketplace still lists Anthropic's plugins, but it installs them from the claude-plugins-official repository, where Anthropic develops them. The listing stays in one repository and the installed plugins come from the other, so Tomasz should review anthropics/claude-plugins-official to see what his team receives.